`--environment-secret-file <path>` is a required setting of the Claude Code self-hosted runner (self-hosted environments are in public beta on Team and Enterprise plans). The path names a file containing the environment secret. For a runner spawned by the autoscaling orchestrator, the file holds the single-use work-order JWT instead.

```bash
claude self-hosted-runner --environment-secret-file <path>
```

Its paired variable, `SELF_HOSTED_RUNNER_ENVIRONMENT_SECRET`, differs: it carries the secret value itself, not a path. The older `--pool-secret-file` and `SELF_HOSTED_RUNNER_POOL_SECRET` still work and print a deprecation notice to stderr. Preview-program runner builds older than 2.1.216 recognize only those older names.